**Is there a Claude plugin for stock research?**

Yes, Equity Research is a plugin listed in the Claude plugin marketplace at claude.com/marketplace/plugins/equity-research. Its listing describes it in one line: "Equity research tools: earnings analysis, initiating coverage reports, and research workflows". That line names three kinds of tools, namely those for analyzing a company's earnings, those for producing initiating coverage reports, and workflows for research more generally. The marketplace page for Equity Research has an "Add to Claude" button, which opens in a new tab.